**Q: Remote Control used to start automatically from a setting in our repo's `.claude/settings.json`. It stopped doing that. Bug?**

It is a deliberate change in Claude Code 2.1.222. Repo-local settings, meaning `.claude/settings.json` or `.claude/settings.local.json`, can no longer turn Remote Control auto-start on. The restriction applies in one direction only, because those two files can still turn auto-start off. To have Remote Control start automatically again, enable it at user scope through the `/config` command instead of in the repository's settings files.